**Is the Claude for Legal litigation plugin meant for in-house litigators as well as firms? And what do compliance and AI governance people use?**

Yes, it covers both. Litigators, whether in-house or at a firm, install `litigation-legal` and start with `/litigation-legal:matter-intake`. Regulatory and compliance counsel have their own Claude for Legal plugin, `regulatory-legal`, and the first command there is `/regulatory-legal:reg-feed-watcher`. AI governance leads install `ai-governance-legal` and begin with `/ai-governance-legal:use-case-triage`. These pairings of role, plugin and first command come from the plugin table in the repository's QUICKSTART.md.